Zoom Phone exposes outbound calling endpoints for a whole account, a site, a user or a common area, and the path shows which level a request targets. A user is reached through `/phone/users/{userId}/outbound_calling/...`, a site through `/phone/sites/{siteId}/outbound_calling/...`, a common area through `/phone/common_areas/{commonAreaId}/outbound_calling/...`, and the account through `/phone/outbound_calling/...`. Six identical operations exist at every level, and four levels times six gives the 24 operations of the Zoom Phone API's Outbound Calling tag.